**We'd love Claude to work on our incoming support tickets. Should the ticket system notify our app, or should our app keep checking for new tickets? What's the tradeoff?**

Those are the two approaches described by a reference answer in the evaluation set of the Claude Cookbook's Retrieval Augmented Generation guide, published July 2, 2024. Being notified is the push-based approach, which uses webhooks. It is the more scalable option, but it has security implications because it requires a public endpoint. Checking for tickets yourself is the pull-based approach. It is easier to implement, and its drawback is that it makes unnecessary calls to the support ticket system. Push suits a team that puts scale first and can accept the public endpoint, while pull suits one that wants the simpler build.